Anthony Grieco, SVP & Chief Security & Trust Officer at Cisco, is quoted on Anthropic's cybersecurity page: "AI capabilities have crossed a threshold that fundamentally changes the urgency required to protect critical infrastructure from cyber threats, and there is no going back." The same page quotes Igor Tsyganskiy, EVP of Cybersecurity and Microsoft Research at Microsoft, who called the opportunity to use AI responsibly to improve security and reduce risk at scale unprecedented.